An IT lead rolling out Claude to developers on Macs and Linux workstations starts drafting a wrapper script to stop AI-run commands from writing all over the disk or contacting arbitrary servers. Before building it, he should look at what Claude Desktop on Claude for Government already does.

On macOS and Linux, the shell commands Claude runs in a Code session (the software development mode) go through an operating-system-level sandbox. The application constructs it from two organization settings on the Config page: **Allowed network hosts**, the egress allowlist, and **Allowed workspace folders**, the list of permitted local folders. If either one restricts access, the sandbox is active, and the default configuration does restrict access. His work is therefore to set those two lists on the Config page. On Linux he must also install `bubblewrap` and `socat`, and Windows has no such sandbox.